No fix pushed in response to a teammate's review comment is the result to expect when a repository's rules tell PR Steward, the Claude agent that works on GitHub pull requests, to leave human reviewers' comments to the author. To see this, wait until the rules file is on the default branch and then open a test pull request. The teammate comments only once the `claude-pr-steward-watching` label is on; if it doesn't show up by itself, a `@claude steward` comment starts the agent. The file this test checks is `.claude/skills/steward/SKILL.md`.